# Design note: splitting control plane from data plane in a Managed Agents service

**Context.** A TypeScript service starts a Claude Managed Agents session whenever a ticket arrives. A session is one run of an agent, and the agent is the object that carries the model, system prompt and tools. This note settles who creates what.

**Constraint.** A session cannot be started from nothing. It must point at an agent that already exists, which makes agent creation the first step in any design. Agents are also persistent, reusable and versioned, so a single agent can serve every ticket.

**Decision.** The agent and its environment are defined as files in version control and synced with the `ant apply` CLI command, which is the recommended route. Responsibilities divide in two:

- The control plane, meaning create and update operations, belongs to the CLI.
- The data plane, meaning sessions started with the stored agent ID, belongs to the service code.

The ticket handler therefore contains only this call from the TypeScript SDK, whose Managed Agents methods sit under `client.beta`:

```typescript
async function startRun(agentId: string, environmentId: string) {
  const session = await client.beta.sessions.create({
    agent: agentId,
    environment_id: environmentId,
    async_tools: { type: "enabled" },
  });
  console.log(session.id, session.status);
  return session;
}
```

The `agent` field accepts the bare ID, as above, or an object that also names a version: `{ type: "agent", id: agent.id, version: agent.version }`.

**Rejected alternative.** Calling `client.beta.agents.create` inside the ticket handler was ruled out, because that call does not belong in the request path.

**Exception.** If the service ever has to provision agents programmatically, it may call `agents.create` in code. In production that call still runs during setup, and the ID it returns is stored and passed to each later `sessions.create`.